**Two manifests, two sign-in apps, one AWS role**

A university's messaging team insists that the email add-in sign in through the university's own registered app, while the desktop team keeps the default for spreadsheets and slides. Both should reach the same AWS role. Amara, who manages that role, has to decide which ID to enter.

She enters both. In the Claude Office add-in, Outlook has a separate manifest (the XML configuration file) from Excel, Word and PowerPoint. The Bedrock setup in Anthropic's claude-for-msft-365-install plugin says that if one manifest uses the organization's own Entra app and the other uses Anthropic's, both client IDs must be listed, in two places.

On the OIDC provider:

```bash
--client-id-list "<id1>" "<id2>"
```

As the value of the `aud` condition in the trust policy of the `ClaudeBedrockAccess` role:

```json
["<id1>", "<id2>"]
```

Each token's `aud` is the client ID of the app that the add-in signed in as, and AWS rejects one that isn't listed.